**Our team's Claude Code plugin talks to a deployment API, and everybody has their own token. Is there a way to get Claude Code to ask each person for it?**

Yes. Declare the value under `userConfig` in the plugin's `plugin.json` manifest. That key lists the values Claude Code prompts the user for:

```json
"userConfig": {
  "api_token": {
    "type": "string",
    "title": "API token",
    "description": "Token for the deployment API",
    "sensitive": true
  }
}
```

The option here is named `api_token`, and it has a type, a title, a description and the `sensitive` flag. Watch your spelling inside the option: `userConfig` options are strict, so an unknown key is an error and the plugin won't load.